To save time, an engineer at a board-game marketplace plans to run the process that executes his agent's commands on the shared build machine, right beside the deploy credentials. He expects it to fence in whatever the agent types.

In self-hosted Claude Managed Agents, no such fence exists at that level. The agent's `bash` tool is a real shell that has the worker process's permissions and network access, and the worker does not isolate it. Isolation comes from whatever the worker runs in, so on the build machine the agent could reach what that process can reach.

The Docker Compose stack and the `cma-sandboxes` Helm chart handle this by starting each session's worker in a container or pod of its own. If he launches `ant beta:worker` or an SDK worker himself, it belongs in a disposable container or VM holding nothing he needs to protect.